A bakery owner asks an agent for a monthly sales workbook with running totals and wonders what order the work should follow so the file is usable on delivery. The xlsx skill in the excel-demo of the anthropics/claude-agent-sdk-demos repository, a set of spreadsheet instructions for Claude, gives a six-step workflow:

1. Choose a tool: pandas for data, openpyxl for formulas and formatting.
2. Create a new workbook or load an existing file.
3. Modify it by adding or editing data, formulas and formatting.
4. Save it to a file.
5. Recalculate the formulas.
6. Verify the result and fix any errors.

Step five is marked mandatory whenever formulas are used, and running totals are formulas, so it applies to her workbook. The command is:

```bash
python recalc.py output.xlsx
```

The step is needed because openpyxl writes formulas without calculating their values.